With compaction on the Claude API, the author of the summary is Claude itself. The summary is produced on the server and takes the place of the conversation's older turns. Because of that, an application using compaction has no summarization code of its own to write. The feature comes in two forms, compaction on demand and compaction at a token threshold, and each is in beta.